# `File is too large to read as an image` and `Cannot read this as an image`

These two Claude Code tool errors mark inputs that can't be read as images. `File is too large to read as an image (the limit is 128MB)` appears for a file over 128MB. `Cannot read this as an image: <path> is a pipe or a device` appears when the path leads to a pipe or a device, and `<path>` stands for the path in question.